**How to run a query and read its rows with the redshift-api skill**

These steps follow the redshift-api skill in the redshift plugin of Anthropic's claude-tag-plugins repository. The skill's runtime lacks the AWS CLI, so each Amazon Redshift Data API action is sent as raw HTTP.

1. Prepare the request. Send `POST /` to `https://redshift-data.${AWS_DEFAULT_REGION}.amazonaws.com/` with the headers below. Leave `Authorization` as a placeholder, since the runtime substitutes a real AWS request signature.

```
Content-Type: application/x-amz-json-1.1
X-Amz-Target: RedshiftData.ExecuteStatement
Authorization: placeholder
```

2. Submit the SQL. The body holds the connection fields, the `Sql` string and optional `Parameters`, which are name/value pairs that the SQL references as `:name`. A `StatementName` can be at most 500 characters long.

```json
{
  "ClusterIdentifier": "my-cluster", "Database": "dev", "DbUser": "me",
  "Sql": "SELECT * FROM t WHERE id = :id",
  "Parameters": [{"name": "id", "value": "42"}],
  "StatementName": "lookup-t"
}
```

3. Keep the statement `Id` from the response.

4. Check progress. Set the target header to `RedshiftData.DescribeStatement` and send `{"Id": "..."}`. The `Status` advances through `SUBMITTED`, `PICKED` and `STARTED`, and it ends as `FINISHED`, `FAILED` or `ABORTED`. On `FAILED`, read `Error` for the SQL error message. That field is empty on success.

5. Fetch the rows. Call `RedshiftData.GetStatementResult` with the `Id`. The response has `ColumnMetadata`, `Records`, `TotalNumRows` and `NextToken`. Each record is an array of typed fields.

```json
[{"longValue": 42}, {"stringValue": "foo"}, {"isNull": true}]
```

6. Page through the remaining rows by sending `{"Id": "...", "NextToken": "..."}`.